Noor is building a Next.js chat interface that uses many popular npm packages, including this one:

```
@anthropic-ai/sdk
```

She is curious which outside connections for Claude Code her project's contents would point to.

The claude-automation-recommender skill, in the claude-code-setup plugin, keeps a quick-reference table of detection patterns that maps codebase signals to MCP (Model Context Protocol) servers. Three rows apply to Noor. Popular npm packages suggest context7. The `@anthropic-ai/sdk` package suggests context7 for Anthropic docs. React, Vue or Next.js suggest Playwright MCP.

The skill's reference also gives reasons. With context7, it says, Claude fetches live documentation instead of relying on training data, reducing hallucinated APIs and outdated patterns. With Playwright MCP, it says Claude can interact with the running app, take screenshots, fill forms and verify UI behavior.